**GitLab and GitHub authentication in Claude Tag**

GitLab and GitHub connect to Claude Tag through different credentials. GitLab authenticates with a service account's personal access token. GitHub authenticates with the Claude GitHub App, which is installed separately. Self-managed deployments differ too: a GitLab instance is handled by adding its hostname under **Advanced > Allowed websites** in the connector form, whereas self-managed GitHub follows the GitHub Enterprise setup.